Kenji has joined a team whose automated fixer refused to start on a new repository, and he also wants to understand how a finished fix turns into something a human can review. He needs to know which files to read.

The team uses the Sentry autofix quickstart for Claude Managed Agents. Most of the logic he wants is in `src/fixer.ts`, which runs one session per issue and contains the event loop, the startup checks and the handler for `open_pull_request`. That name belongs to the agent's one custom tool, which the host server answers with its own GitHub token.

The GitHub side lives in `src/github.ts`, which handles the branch protection check and pull request creation. At startup the server verifies that an active ruleset requires a pull request for `GITHUB_BASE_BRANCH` and exits if none does, so Kenji checks that ruleset first.